**Why won't our self-hosted deployment save a new agent that names the MCP server?**

*Chicken-and-egg problem: I want to create the agent so I can add its Keycloak user, but the self-hosted Claude Managed Agents deployment refuses to save it. What's the right sequence?*

Check whether the deployment's operator has set up their server yet. Until they have, the deployment can refuse to save an agent that names the MCP server.

For a Keycloak realm that accepts the deployment's workload authorization grants, start with the agents and subagents that already exist. Get each one's ID and scopes from the operator and create its Keycloak user. After the operator has set up their server, repeat the same steps for each new agent: add a user, assign its roles, and link it to the agent.